**Q: As quality manager, I'd expect to see in the write-up which day night-shift events were counted under. Does the Claude for Manufacturing root cause skill cover that?**

Yes. The `root-cause-capa` skill tells Claude to state the shift boundary rule in the evidence appendix, so that the quality manager can check it against what they know. That rule decides which production day a cross-midnight shift belongs to. It is specific to each plant and is captured during `onboarding`.

The check is worth making because, according to the skill's time-alignment reference, a wrong rule puts night-shift events on the wrong day. The pattern check then reports a difference between shifts that is really a difference in bookkeeping.